# Questions and answers on Claude Tag model lists

Claude Tag is Claude in Slack, configured per scope: a channel, a workspace, or the organization.

**Where does an admin pick the model?**
The **Model** setting picks what new channel sessions in a scope start on. Open `claude.ai/admin-settings/claude-tag`. The **Model** row on that main page covers the organization. For a workspace or channel, go to the **Channels** tab under **Claude's access**, open the scope's page, and use its **General** tab.

**Does the picker depend on what a particular member can use?**
No. It shows the models the organization allows, such as Opus and Sonnet models, whatever a given member's own access is.

**Can a channel follow new models automatically?**
Yes. Choose a model family in the picker. Sessions start on the family's newest allowed model, and the scope advances when the organization receives a newer one.

**We set `availableModels` in Claude Code server-managed settings. Does Slack respect it?**
That allowlist isn't applied on the Team plan. On Enterprise it is applied in only some organizations.

**What do members see if it isn't applied?**
They get the organization's full Claude Tag model list, both when asking Claude to switch and in the direct message model selector. Sessions begin on the scope's **Model** value with no allowlist check. The admin **Model** picker still shows just the allowed models.

**Why is an allowlisted model absent in Slack?**
Whether or not the allowlist applies, Claude Tag offers only the models it supports.